**The error itself suggests unrestricted network access. Should I just flip the setting?**

My Claude Managed Agents code calls the Claude API from a `limited` cloud sandbox and gets rejected. The message ends by suggesting a sandbox with full network access, so changing the environment seems like the officially blessed route. Any reason not to?

**Answer:** Yes, leave the environment on `limited`. Switching to `unrestricted` networking is the wrong remedy for the Claude API's 400 and 403 sandbox-restriction errors in Managed Agents (beta), and that holds even when the message proposes full or unrestricted network access. Under `unrestricted` networking, anything in the sandbox can leave it. Relocate the rejected Claude API calls so that they run outside the sandbox.